**How many places can I run Claude citations?**

*We haven't picked a hosting route for Claude yet, and cited answers are a must. Could you list every platform that has them so I can rule some out?*

Seven platforms offer citations, the feature that returns the document passages supporting Claude's claims:

1. Claude API
2. Amazon Bedrock
3. Amazon Bedrock (bedrock-runtime)
4. Claude Platform on AWS
5. Claude Models on Google Cloud (Anthropic managed)
6. Claude Models on Google Cloud (Google managed)
7. Microsoft Foundry

On each of them, the feature is stable, is reached through the Messages API, and is available for all models. If your shortlist comes from these seven, citations eliminate none of the candidates. The exclusion to plan around is Claude Managed Agents, where citations are not available.